A contractor has been hired to add Claude to a museum's audio-guide app for iPhone, with no secret key inside the build. He wants to send the museum one email listing everything he needs before his first day.

The method he will set up is App Attest, which authenticates iOS and macOS apps that call the Claude API from the device and is used through the beta Claude for Foundation Models Swift package. His list has three items:

- The Apple Developer Team ID for the app.
- The admin role in the museum's Claude Console organization, which setup requires.
- The **App Attest** capability, added to the app target in Xcode under **Signing & Capabilities**.

With these in place, the app can be registered in the Claude Console.